**How can I recognize in my logs that a Claude API 400 was caused by altered thinking blocks rather than something else?**

Look at the message of the `invalid_request_error`. It starts with the position of the offending block, for example `messages.1.content.0`, and contains this text:

```text
`thinking` or `redacted_thinking` blocks in the latest assistant message cannot be modified. These blocks must remain as they were in the original response.
```

Keep it separate from the prefix check failure, whose message says that a block is bound to a different conversation. Because the two failures are different, setting `prefix_mismatch_behavior` might not clear the "cannot be modified" error. The remedy is to send the `thinking` and `redacted_thinking` blocks back exactly as the API returned them.